A Compliance Access Key (`sk-ant-api01-...`) is created in claude.ai and authenticates calls to the Compliance API's chat, file, project and attachment endpoints, which serve Claude Enterprise organizations only. The key needs the `read:compliance_user_data` scope for retrieval, and the delete endpoints additionally demand `delete:compliance_user_data`. No other key type can be granted either scope. An Admin API key (`sk-ant-admin01-...`) sent to these endpoints gets 403 Forbidden. In cURL, the Compliance Access Key travels in this header:

```bash
-H "x-api-key: $ANTHROPIC_COMPLIANCE_ACCESS_KEY"
```